**Linked billing errors on `/v1/chat/completions`**

`/v1/chat/completions` reports linked billing refusals in a different form from `/v1/messages`. Linked billing is the Claude Platform OAuth beta feature for billing a customer's linked Claude organization. On this endpoint:

* The linked billing error code isn't sent.
* `error.type` is `invalid_request_error`.
* `error.code` holds the error type, such as `billing_error`.
* The request ID is in the `x-request-id` header.

Match on the HTTP status and `error.code`. The two `402` errors look alike here, and so do the `403` errors, so work through every cause that fits. A `401` for an access token is an exception and keeps the `/v1/messages` form.